**Direct versus nested `document` blocks in assistant messages**

A `document` block is judged by its position in Claude API version `2026-10-21`. Placed directly in the content of an `assistant` message, it makes the Messages API return a 400 error. Nested inside another block, it is still accepted; a web fetch tool result that Claude returned earlier is one such case. An application supplying its own documents should put them in `user` messages.